When a code request in a Slack channel has nothing to clone right after the channel leaves the earlier Claude in Slack, the cause is missing configuration. Repositories and other connections belonged to individual users' linked accounts, and they aren't transferred in the switch. An admin resolves this by adding connections and setting up GitHub access. Beginning without any access of its own is how the New version, Claude Tag, works.